**The lockdown conversation in `/telegram:configure`**

`/telegram:configure`, from the Telegram plugin in Anthropic's claude-plugins-official repository, tells Claude to show the allowlist and ask, "Is that everyone who should reach you through this bot?" If the answer is yes and the policy is still `pairing`, Claude is to offer this command proactively, without waiting to be asked:

```
/telegram:access policy allowlist
```

If people are missing, they DM the bot and are paired first. If the allowlist is empty and the user has not paired yet, the user begins by DMing the bot to capture their own ID.